**The `mirror_error` system message**

`mirror_error` is the subtype of a system message that the Claude Agent SDK emits into the query's message iterator when a batch sent to a `SessionStore` adapter's `append()` method still fails after its retries. Along with emitting it, the SDK logs the error, drops the batch, and continues the query. The agent keeps working through a store outage because the Claude Code subprocess writes transcript entries to local disk before they are forwarded to the store.

```typescript
{ type: "system", subtype: "mirror_error" }
```